Several consecutive messages in a Claude Compliance API local session transcript can show the same `created_at` value (RFC 3339, UTC). They come from one call: each takes the call's timestamp, and they are listed in transcript order. A client that groups messages by call cannot assume a page holds the whole group, because the endpoint may split it across pages. Calls themselves run oldest first, or newest first under `order=desc`. These entries are the `compliance_local_session_message` objects in the `data` array of the "Retrieve local session messages" response.